**Checking whether usage credits are on when a plan limit warning arrives (TypeScript Agent SDK)**

A warning about a plan usage limit reaches a TypeScript Agent SDK app as a `"rate_limit_event"` message with the status `"allowed_warning"`. From Claude Code v2.1.295 onward, that same warning can also tell the app whether usage credits are turned on for the account. The answer is in `rate_limit_info.overageEnabled` on `SDKRateLimitEvent`. Because the type declares it optional, handle an undefined value separately from `false`.

```typescript
if (message.type === "rate_limit_event") {
  const { status, overageEnabled } = message.rate_limit_info;
  if (status === "allowed_warning" && overageEnabled === false) {
    console.log("Usage credits are turned off for this account.");
  }
}
```